**`environment_not_found` from Claude's beta Environments API. Which field should I look at?**

Look at `settings.environment_id`. In the Claude platform's beta Environments API, the error code `environment_not_found` comes with HTTP status 404 and means that the value in `settings.environment_id` names no Environment within the organization's reach. The condition is defined relative to your organization, so the ID has to refer to an Environment that your organization can reach. The error's `details` object is of type `BetaEnvironmentNotFoundErrorDetails` and contains `error_code: "environment_not_found"`.